Environment work routes, found under `/v1/environments/{id}/work` for Claude Managed Agents environments, are divided between two IAM actions on Claude Platform on AWS. `GetEnvironment` authorizes three reads: `GET /v1/environments/{id}/work`, `/work/{work_id}` and `/work/stats`. `ProcessEnvironmentWork` authorizes `POST /v1/environments/{id}/work/{work_id}` and the `/ack`, `/heartbeat` and `/stop` routes below it. It also authorizes `GET /v1/environments/{id}/work/poll`, even though that route uses the `GET` method.